API tracing, the OpenTelemetry tracing done by the Claude API, records four things that SDK tracing in the Anthropic SDK does not. These are each model run within a request, Managed Agents turns, server tools run by the API, and MCP connector tools run by the API. They also appear when API tracing and SDK tracing are set up together.